Xero is one of the ledgers of record supported by `month-end-prep`, the skill in Anthropic's small-business plugin that reconciles the books at month end. Its register has a shape of its own, made up of bills, invoices and the bank queue. Xero also has its own attention signal, the indicator that the skill uses to flag items for the owner, and that signal is unreconciled bank lines. The mapping is written in `reference/xero-reconcile.md`.